**Telling the script's work from a colleague's**

A museum's exhibit-label plugin gained a new version around the time that an automated upload lost its connection. Several people and scripts can publish there, so the developer has been guessing from timestamps.

The Plugins API on Claude Platform records the creator. A plugin or a version is yours if its `created_by` field is an `api_actor` carrying your key's `api_key_id`. To learn that ID, read it on an earlier upload that you made with the same key, then compare it with the `created_by` of the version in question.

The ID identifies a key and cannot separate runs. If several runs share the key, or you do not know the ID, also compare the version's `release_notes` with what you uploaded. This check is a read, so the key needs a read scope as well as `write:plugins`.